The QuickDesign CLI skill gives Claude a list of strong signals that a requested video should have no speech. They are the phrases "OOTD reveal", "motion only", "no audio", "B-roll" and "Pinterest aesthetic", along with any request for a reel that animates static images. When a brief for the `quickdesign` CLI contains one of them, Claude goes ahead with the silent format and does not ask the user to choose between a spoken and a silent video, a question that the skill reserves for ambiguous requests.